**Q: I tried putting `{ name: "delete_record", permission_policy: "always_ask" }` into the `tools` option of `createSdkMcpServer()` in the TypeScript Agent SDK. Isn't that where it belongs?**

No, that option accepts tool definitions, not policy entries. For an in-process MCP server, spread the config that `createSdkMcpServer()` returns into an object under `mcpServers` and add the policy list beside it. Here `deleteRecord` is a tool defined with `tool()` under the name `delete_record`:

```typescript
const records = createSdkMcpServer({ name: "records", tools: [deleteRecord] });

const options = {
  mcpServers: {
    records: {
      ...records,
      tools: [{ name: "delete_record", permission_policy: "always_ask" as const }]
    }
  }
};
```

`always_ask` requires approval for calls, and `always_deny` blocks them. Policies need Agent SDK v0.3.301 or later and Claude Code v2.1.301 or later. An older executable ignores the list and enforces neither value.